**PKCE verifier versus code challenge**

The PKCE code verifier is a random secret showing that your back end started a Linked billing approval (Claude Platform OAuth, beta). Store it with `state` on your back end, tied to the browser session and the customer's record. The pushed authorization request to `auth.claude.com` sends a derived `code_challenge` with `code_challenge_method: "S256"`. In Python:

```python
import base64
import hashlib
import secrets

code_verifier = secrets.token_urlsafe(64)
digest = hashlib.sha256(code_verifier.encode()).digest()
code_challenge = base64.urlsafe_b64encode(digest).rstrip(b"=").decode()
```